**Q: How would an eval notice the main agent cutting corners or choosing the wrong skill?**

Anthropic's single-agent-loop-kit calls these "shortcut" and "wrong pick". A shortcut follows a fold (a subagent becomes a skill and tools in the main agent) or a merge of subagents: the main agent answers from a tool it now holds, where a specialist gathered more. A plain task in each neighbouring domain catches it, graded on a fact only the full lookup supplies, not on the lookup, with two or more reps because it tends to show in one. A wrong pick follows a fold or an as-tool change (calling a subagent as a tool): the wrong skill or tool is used, or none. One plain task per domain catches it, plus a few asks loose enough to belong to two domains, graded on the outcome.